The MCPJam connector, which links Claude to MCPJam projects for testing and improving MCP (Model Context Protocol) servers, includes tools named for goals, swarms, personas and insights. Its Claude marketplace listing shows these eight among its tools:

```
create_goal
archive_goal
cancel_goal_run
create_swarm
archive_swarm
cancel_swarm_run_insights
create_persona
cancel_study_insights
```

An MCPJam account and access to a project are needed to use the connector.